A per-team Google Cloud project gives a team its own Anthropic organization on Claude Models on Google Cloud (Anthropic managed), and a spend limit on that organization restricts what the team spends. Setting a limit on one workspace doesn't achieve this alone. IAM roles granted on a project let the team use every workspace in that project, so the team isn't confined to the workspace that has the limit.